**Finding an email remembered only by its subject matter**

A private equity associate recalls that a counterparty discussed a cap months ago, but not when or in which folder. Scrolling has turned up nothing.

She can ask the Claude for Outlook add-in (Pro, Max, Team, and Enterprise plans) to find the conversation by topic: "When did we last discuss the cap with Fernwood?" Claude searches her mailbox by keyword, using words it picks from her request. Results come back as citations that open the source message in Outlook, so she can verify every answer against the original email.

Claude searches only her own mailbox, not shared or delegate mailboxes. Search may not work in Outlook on the web with Chrome or Microsoft Edge at version 137 or earlier, or on Windows with the Microsoft Edge WebView2 Runtime at version 137 or earlier.